**Q: When one source hits its rate limit, I expect Enterprise Search either retries right away or halts the whole search. Which is it?**

Neither. The source-management skill in Anthropic's Enterprise Search plugin tells Claude not to retry immediately, so that the limit is respected, and to continue with the other sources instead of blocking the entire search. Claude is also to inform the user, with this template:

```
Note: [Source] is temporarily rate limited. Results below are from
[other sources]. You can retry in a few minutes to include [source].
```

Digests have one more rule. If the rate limit arrives mid-scan, Claude should note which time range was covered before the limit hit.